A platform engineer at a game studio onboards each new project team with a pile of shell scripts. They send raw HTTP requests to create a workspace, invite people, and look up API keys. The rest of his tooling is written in Go, and he wants the onboarding logic there as well.

Since August 26, 2026, the Admin API, which manages an organization on Claude Platform, has been available in the client SDKs under `client.beta.organization`. The languages are Python, TypeScript, C#, Go, Java, PHP, and Ruby, and the `ant` CLI supports it too.

Coverage includes organization info, members, invites, workspaces and workspace members, API keys, and rate limits. It also reaches service accounts, workload identity federation issuers and rules, and customer-managed encryption keys. The workspace, invite, and key steps all fall within that list, so he can rewrite them with the Go SDK.